**Q: I keep hearing the name IDC Quanta and I'm new to market research tools. What is it, and what would I use it for inside Claude?**

IDC Quanta is an AI-powered technology intelligence platform from IDC Research (IDC). It gives customers access to IDC's proprietary forecasts, market data and research. Anthropic's October 28, 2026 article on IDC names four kinds of work that IDC Quanta enables in Claude: benchmarking performance, sizing markets, choosing vendors and shaping strategy. The way of working is conversational. A customer describes the question they are working on, and Claude answers it using IDC's intelligence, drawing on that proprietary data and research.